A sales representative heard that he could get help from Claude inside his team's chat and tried to sign in, but nothing worked yet. The setup has an order. Claude in Slack, the app that adds Claude directly to a Slack workspace, became available on October 1, 2025 through the Slack Marketplace for teams on paid Slack plans. Anthropic states that workspace administrators must first approve the Claude app before individual users can authenticate with their Claude account. The representative should confirm that his team is on a paid Slack plan and ask a workspace administrator to approve the Claude app, since administrators control organization-wide app approval. After that approval, he can authenticate with his existing Claude account.